A patch written to shrink attack surface can bring in fresh bugs of its own, memory-safety bugs among them, because it is new code. For that reason no gate patch moves on to validation until it has been reviewed adversarially. The same reasoning covers later edits: if the user or a maintainer rewrites a gate, the rewrite needs that review too, and Claude's report says so. Both points are instructions in Default Attack Surface Reduction, Stage 1 of the attack-surface-analysis skill in the Claude Security plugin.